**Q: I'd like to draw a progress checklist for the background jobs my Managed Agents agent starts. Can I learn the steps and a label up front?**

Yes, from the `workflow_run.created` event in the Claude Managed Agents API (beta), which announces a workflow run (background work the agent starts). Its `name` is what the agent wrote, or a name the server assigned. Its `description` is the agent's text passed on as written, or `null` if the agent gave none. The `phases` array lists the phases that the run's plan declares, in the plan's order. Every phase has an `id`, a `name` and a `description`, which is `null` when the agent supplied none. The array can be empty, so your checklist needs a fallback for runs without declared phases.